**Withdrawing an organization-owned Plugin while keeping a way back**

An administrator in a Claude Enterprise organization may want people to stop using an organization-owned Plugin without losing it. Calling Delete Plugin in the Plugins API does not fit, since `DELETE /v1/organizations/plugins/{plugin_id}` erases the Plugin and all of its versions permanently. The reversible choice has two parts. Any group settings for the Plugin have to be removed or changed, as they take precedence over the organization-wide setting for their members. The organization-wide installation setting itself is then given the value `not_available`.